# Pairing session: logging the start of a Managed Agents task

*Two engineers are adding logs to a Python service that launches Claude Managed Agents sessions.*

**Ines:** I collapsed create and send into one request. The first instruction now travels in `initial_events`, next to `agent` and `environment_id`:

```python
session = client.beta.sessions.create(
    agent=AGENT_ID,
    environment_id=ENVIRONMENT_ID,
    initial_events=[
        {"type": "user.message", "content": [{"type": "text", "text": "Find flaky tests in the billing package."}]},
    ],
)
```

**Tomas:** That saves a call. When do you write the "task started" line?

**Ines:** When the status moves from `idle`, meaning awaiting input, to `running`. That logic was already there.

**Tomas:** It will block forever now. A session seeded with a non-empty list is created in `running` and has no initial `idle` phase to leave. The create response already carries the answer, so read `status` from it.

**Ines:** I also want the ID of that first message in the log. Is it on `session`?

**Tomas:** No, the response leaves the seeded events out. They do exist by then, because the platform saves each one in the order you listed them and assigns its ID before the call returns. You have to list them to see the IDs.

```python
print(session.id, session.status)
events = client.beta.sessions.events.list(session.id)
```

**Ines:** Do I need a delay before listing?

**Tomas:** Not for the seeded events, since they were persisted before you received the response. If a caller never uses the IDs, it can skip the list call entirely.